**Q: Fresh install, minimal config, no `console` key anywhere. Is my self-hosted Claude Managed Agents server serving its console or not?**

It is. Whether the server serves its console depends on `console.serve`, and that setting defaults to `true`, so a settings file that never mentions it leaves the console on. The matching environment variable is `CMA_CONSOLE__SERVE`. To turn the console off, set the value to `false` in the YAML settings file:

```yaml
console:
  serve: false
```

A change to the file takes effect after a restart. With Docker Compose, run `docker compose restart cma-server`, then check that `docker compose ps cma-server` shows `healthy`, because the restart succeeds even when the server can't start.